**Three sets of domain lists for an entry in `predefined_agents`**

Listing an agent under `predefined_agents` of `subagents` (`predefinedAgents` in Java and PHP, `PredefinedAgents` in C# and Go) places it in a multiagent session of Claude Managed Agents, a beta product. Its `web_search` and `web_fetch` tools are bound by three sets of per-tool lists: its own `allowed_domains` and `blocked_domains`, those of any agent that called it, and the current lists of the agent that the session runs. All lists that apply to the thread are enforced at the same time.